An online retailer classifies its product catalog overnight by sending requests to the Claude API as a batch, each using structured outputs to get JSON that follows a schema. The loader imports every result marked as successful, and one morning it chokes on a row with incomplete JSON.

Result type alone doesn't prove that the JSON is usable. Models later than Claude 5.5 can stop with `schema_enforcement_failed` when a response doesn't match its schema, and in batch results such a request carries the type `succeeded`. Its JSON can be cut short or absent all the same.

The loader needs a second condition: after seeing `succeeded`, it should read the response's `stop_reason` and parse only when the value is `end_turn`. Responses with `schema_enforcement_failed` should be discarded and their requests sent again, since those requests are valid and can succeed.